A senior security engineer keeps getting pulled off his own projects because analysts need help reshaping data. He is looking for evidence that AI has shortened this kind of queue anywhere else.

Anthropic's case study on Tines, a workflow automation platform that uses Claude in Amazon Bedrock, addresses that handoff. Stephen O'Brien, who leads the Product team at Tines, described the earlier situation: "Previously, security analysts needed to consult or collaborate with a security engineer to solve a complex data transformation." He said Claude has helped create "a profound usability gain of our product, around 10–100x improvement" in data transformations. The figure is O'Brien's approximate range, and it concerns usability. The case study says security analysts now complete instantly what previously required security engineers.